**`agent_toolset_20260401` alongside an `mcp_toolset` in Python**

`agent_toolset_20260401` is the built-in toolset of Claude Managed Agents (beta), and it can sit in the same `tools` list as an `mcp_toolset`, which covers the tools of a Model Context Protocol (MCP) server. This Python SDK call creates an agent on `claude-opus-5-6` with both, using GitHub's MCP server:

```python
agent = client.beta.agents.create(
    name="GitHub Assistant",
    model="claude-opus-5-6",
    mcp_servers=[
        {
            "type": "url",
            "name": "github",
            "url": "https://api.githubcopilot.com/mcp/",
        },
    ],
    tools=[
        {"type": "agent_toolset_20260401"},
        {"type": "mcp_toolset", "mcp_server_name": "github"},
    ],
)
```

No token appears here, because credentials are supplied at session creation.